For a year-end newsletter, a museum trust's developer wants a month-by-month picture of how often one gallery's staff signed in during 2026. The gallery's key returns no copied sign-ins for October or November, and rerunning the export changes nothing.

The gap is expected behavior of the Compliance API Activity Feed on Claude Platform. Sign-ins, sign-outs, and some setting changes are recorded once for the parent organization (the trust), and the gallery's key reads copies made for its linked organization. The feed does not backfill those copies, so activities from before December 2026 have none.

The developer can begin the gallery's series in December 2026 by setting `created_at.gte` accordingly. For earlier months, the original activities are the ones to query: use a key for the parent organization and leave out the `organization_ids[]` filter. A parent key never returns copies.